Logging in to a product with a Claude account is one capability, and charging a product's Claude usage to the customer's own Claude organization is another. The first is called Signing in with Claude and the second Linked billing, and both are powered by Claude Platform OAuth. Teams adopting either one are building on prerelease software, since Anthropic offers it as a Beta Service. It might not suit production use, and changes to behavior, parameters, or endpoints are possible while the beta lasts.